A freelance web developer juggles four kinds of work: quick label changes, a client on a tight budget, ordinary feature work, and one stubborn concurrency bug. He wants Claude Code to spend a different amount of reasoning in each repository.

Claude Code's `effortLevel` setting, which gives a default effort level to models with no saved level, accepts four strings:

- `"low"` uses the least reasoning and suits short, scoped, latency-sensitive tasks that aren't intelligence-sensitive, like the label changes.
- `"medium"` cuts token usage for cost-sensitive work that can give up some intelligence, like the budget client.
- `"high"` balances token usage against intelligence.
- `"xhigh"` reasons more deeply and spends more tokens, which fits the bug.

In the budget client's `.claude/settings.json`, he writes:

```json
{
  "effortLevel": "medium"
}
```